In a newsroom, a fact-checking agent records that a quote was misattributed, and the headline agent running beside it repeats the error ten seconds later. Both share one set of notes and run in separate containers on the paper's infrastructure.

This lag is expected for Claude Managed Agents memory stores in a self-hosted environment. Each session's `EnvironmentWorker` (Python, TypeScript or Go SDK) holds its own working copy and syncs on an interval, 15 s by default. A change from one running session reaches another only after both have synced: the writer uploads, then the reader downloads. That typically takes well under a minute. Cloud sessions, where Anthropic runs the container and mounts a live FUSE filesystem, see each other's changes almost immediately.

The team can lower `memory_sync_interval` (Python, in seconds, minimum 5) to narrow the window, at the cost of more memory-store requests, or use cloud sessions.